A key created for just one Claude Enterprise child organization can still reach every group held by the parent organization. Under centralized management, an Enterprise plan beta, groups live at the parent level. The keys with this reach are those a child organization's primary owner creates for their own organization with `read:org_audit` or with the group scopes, `read:rbac_groups` and `write:rbac_groups`.